A playbook analysis built on one governing law may not transfer as written to a SaaS agreement that chooses another. It may also fail to carry over when the deal reaches jurisdictions with statutory overrides, for example through California consumers or users based in the EU. Since a team's positions rest on the governing law recorded in its commercial-legal CLAUDE.md, Claude is instructed to flag both situations. That instruction belongs to the saas-msa-review skill in Anthropic's claude-for-legal repository.